**Q: I'm a bit nervous about losing months of analysis. Am I right that my Claude Science app files survive the shutdown but won't appear in Claude on their own?**

You have it right. Anthropic said in its December 15, 2026 announcement that work done in the standalone Claude Science app is not deleted when access to the app ends. It also won't show up in Claude by itself. The work is saved on the computer or server where the app is installed, not in your Claude account, and for that reason Anthropic cannot move it automatically. Moving it is a step you take yourself at claude.ai/move-claude-science.